Two views of an MCP-served skill's files can differ: the `resources` manifest in the entry a host holds, and the live result of `resources/directory/read`, which may be newer or older. Nothing like a common version number or cache token exists to show whether both reflect one snapshot of the server. For deciding what is readable under the current approval, the manifest governs, and adding files to it from a directory result is prohibited (MUST NOT). These rules come from SEP-2640, the Final Model Context Protocol Skills Extension proposal created 2026-04-23.